**Which block holds a shortcut for the fullscreen diff panel?**

When you rebind a key for the panel that `/diff` shows in Claude Code's fullscreen rendering, the right `context` value depends on the action. Opening or closing the panel, scrolling its file list, filtering test and generated files, and expanding pre-session changes all go in a `Global` block. Only cycling the comparison base, `app:cycleDiffBase`, goes in a `DiffPanel` block, which applies while the panel is open.

```json
{
  "bindings": [
    { "context": "DiffPanel", "bindings": { "ctrl+e": "app:cycleDiffBase" } },
    { "context": "Global", "bindings": { "ctrl+y": "app:diffFileListDown" } }
  ]
}
```

The other `Global` names are `app:toggleReplTab`, `app:diffFileListUp`, `app:toggleDiffNoiseFilter` and `app:toggleDiffPreSession`.